Rosa runs a food pantry with four staff. In one week she has to draft a donor appeal, plan a newsletter and post a job for a volunteer coordinator, and she wonders whether Anthropic offers anything for teams stretched this thin.

Anthropic's article "Expanding Claude for Nonprofits," dated Oct 26, 2026, addresses her case. It introduced a new Claude for Nonprofits plugin, which brings new skills to every verified nonprofit organization. Anthropic said the plugin takes on the operational work that stretches small teams across fundraising, marketing and hiring, the three areas on Rosa's list.

One condition matters for her: the plugin's skills are for nonprofit organizations that are verified. The article is listed among Anthropic's nonprofit resources at claude.com/resources/nonprofit, where Rosa can find it.